Once a website is live, its owner may want to read contact form messages, learn whether search engines can read the pages, or print a QR code that opens the site. In a Claude chat, the first takes the question "any new enquiries?", the second takes "is my site on Google?", and the printable code can be requested as well. These follow-up features are provided by WeInc, a website connector in the Claude marketplace.